**A flagged Bash allow rule stays active in Claude Code**

An overly broad allow rule like `Bash(git -C * status *)` remains in force after Claude Code flags it. Nothing about the way it matches is altered, so commands with extra options at the first `*` are still approved without a prompt. Narrowing the rule is left to you, and prompting you to do so is the purpose of the warning that says the rule "has a wildcard before the rest of the command".